`parse_peak_names` is a helper function in the PeakVI reference of the scvi-tools skill, part of Anthropic's Bio-Research plugin. It converts scATAC-seq peak names of the form `chr1:1000-2000` into BED format by splitting on ':' and then '-'. The result is a pandas DataFrame with chrom, start, end and peak columns, prepared for annotating peaks with their nearest genes using pybedtools or a similar tool.

```python
import pandas as pd

def parse_peak_names(peak_names):
    """Parse peak names into bed format."""
    records = []
    for peak in peak_names:
        chrom, coords = peak.split(':')
        start, end = coords.split('-')
        records.append({
            'chrom': chrom,
            'start': int(start),
            'end': int(end),
            'peak': peak
        })
    return pd.DataFrame(records)
```